A used-camera marketplace's developer is filling in a config file for the Claude login and reaches a field labeled "expected issuer." The browser visibly bounces through `auth.claude.com`, yet the callback carries a percent-encoded URL on another host, which looks like a mistake.

That other URL is correct. For Sign in with Claude, a Beta Service, the issuer is `https://identity.anthropic.com/users`, even though the redirect comes from `auth.claude.com`. The value is checked in two places:

1. The callback's `iss` query parameter arrives encoded as `https%3A%2F%2Fidentity.anthropic.com%2Fusers`. After URL decoding, it must be exactly `https://identity.anthropic.com/users`. If it's missing or different, the back end stops and redirects to an error page.
2. The ID token, the JWT that Anthropic signs, has an `iss` claim that must hold the same string, or the token is rejected.

One config entry with that exact value serves both checks.